A developer maintaining a code-migration tool hears that taking away a token allowance made Claude Fable 5.2 cheaper. His prompts contain no allowance text. He uses task budgets, a beta feature of the Claude API, and wonders whether to turn that off to get the same savings.

Anthropic's result doesn't answer his question. The finding concerns harnesses that write a token budget into the prompt, showing the model the total for the task and how much is left. On coding tasks at `high` and `xhigh` effort, removing a large budget of that kind lowered Claude Fable 5.2's cost with equivalent performance. The API's task budgets were outside that testing, so the result says nothing about them in either direction.

If one of his other services does print a budget into its prompt text, the advice applies there: test those tasks with the text removed.